Locating where a function is defined, or which code calls it, can mean scanning files, and in a monorepo or a repository with millions of lines unrelated file reads fill the context window. Claude can ask the language server for the definition or the callers instead. In Claude Code, the way to get that behavior is a code intelligence plugin.